# Worked example: what memory a Chat conversation can use in Claude Desktop on 3P

Dana uses Chat in Claude Desktop on third-party (3P), version 20.24353.0, and has a project named Onboarding. Memory here means notes that Claude keeps and that chats and tasks share.

**Monday, inside Onboarding.** Claude can read, add to and update the project's notes, which the project's chats and tasks share. Since version 20.10192.0, projects share memory by default, so Claude can also read Dana's own user memory here. It cannot change that memory from inside the project.

**Tuesday, outside any project.** The permissions are reversed. Claude can read, add to and update Dana's user memory, and her tasks outside a project share those notes. It can read the projects' memory but not change it. Memory outside a project needs version 20.3155.0 or later. Conversations outside a project don't use memory on earlier versions or in Claude for Government.

**Wednesday, a request to forget.** Dana wants an outdated Onboarding note removed. From version 20.12914.0, Claude can delete a note when the user asks it to forget something, provided that it is a note Claude can update. Dana therefore asks in a conversation inside Onboarding, because outside the project those notes are read-only.

**Thursday, a pause.** Dana pauses memory. Chat does not use memory during a pause, but a conversation she already had open doesn't always stop at once.

**Friday, memory back on.** Dana began a new conversation during the pause and now turns memory on again. On version 20.24353.0 or later, that conversation uses memory from this point.